# Code review: an operations script for a self-hosted Managed Agents environment

A teammate submitted this Python script for cancelling a work item in a Claude Managed Agents self-hosted environment, with a plan to run it on the machine that hosts the worker:

```python
import os
import anthropic

client = anthropic.Anthropic(auth_token=os.environ["ANTHROPIC_ENVIRONMENT_KEY"])
client.beta.environments.work.stop(work_id, environment_id=environment_id)
```

**The method call is correct.** `stop` takes the work ID and an `environment_id=` argument, maps to `POST /v1/environments/{id}/work/{work_id}/stop`, and returns `work.state`. The CLI command `ant beta:environments:work stop` does the same job if a script isn't needed.

**The credential is wrong.** The environment key is what a worker uses to take work from the queue. Both `stop` and its sibling `stats` belong to the control plane, where authentication is by `x-api-key`. These requests also need the `managed-agents-2026-04-01` beta header.

**The planned location is unsafe.** The obvious patch is to export `ANTHROPIC_API_KEY` on the worker host and rerun. Please don't. That key is scoped to the organization, and setting it on the worker host exposes it to tool calls made by the agent.

**Requested change.** Move the script to a machine outside the worker host, provide the API key there, and construct the client without the environment key:

```python
import anthropic

client = anthropic.Anthropic()
client.beta.environments.work.stop(work_id, environment_id=environment_id)
```

Any monitoring job that calls `client.beta.environments.work.stats(environment_id)` should move to that machine as well, for the same reason.